Firm and enterprise deployments of the Legal Builder Hub plugin, from Anthropic's `claude-for-legal` repository, are advised to use `restrictive` mode, which refuses any registry, publisher or MCP connector that an admin has not listed for community skills. The default is `permissive` mode, where an off-list item only produces a warning. Either way, the check happens before the installer reads third-party content. Both modes belong to the plugin's admin-controlled allowlist file:

```
~/.claude/plugins/config/claude-for-legal/legal-builder-hub/allowlist.yaml
```